**Q: Once Claude spots the renewal date in a SaaS contract, where does that information go?**

In the commercial-legal plugin of Anthropic's claude-for-legal GitHub repository, subscription agreements are reviewed with the saas-msa-review skill. That skill tells Claude that when it finds the renewal date and the notice window, it should hand both off to another skill, renewal-tracker. The renewal-tracker keeps a register of agreements and expects each handoff as a record with specific fields, such as `initial_term_end` and `notice_period_days`. Anyone who needs the full schema for that register can find it in `skills/renewal-tracker/references/renewal-register.yaml`.